A solo developer has shipped three features this week that an AI assistant wrote, and she has not clicked through any of them herself. The code compiles, but she wants to know whether the screens behave when someone actually uses them.

Qlane is meant for that gap. It is a connector listed in the Claude marketplace, and it runs an app and tests it in a real browser. Its tagline states the division of work: "AI writes your code. Qlane runs the app and tests it."

To start, she opens the Qlane page in the Claude marketplace and selects "Add to Claude". According to the listing, she can then set up testing for her repository from a conversation, check that the app starts, and begin a test run.